**Are Claude Skills limited to certain plans?**

*A coworker told me Skills are only for the higher tiers. True?*

Your coworker is mistaken: Skills, the folders of instructions, scripts, and resources that Claude loads for specialized tasks, are available on all Claude plans. There is a prerequisite, but it is a setting. Code execution and file creation has to be enabled, because Skills depend on Claude's secure sandboxed computing environment and can't function without it. If Skills aren't working for you, check that setting first. On Team and Enterprise plans you won't see the toggle yourself, since an organization Owner controls it in Organization settings.